**Matching the TypeScript and Go SDKs from the Python SDK**

The CLAUDE.md contributor guide in anthropics/anthropic-sdk-python tells contributors to try to match the TypeScript and Go SDKs on helper and option names, defaults, telemetry tags, model-visible strings and environment variables. Parity has a limit: when it conflicts with Python idiom, idiom wins, and the example given is a context manager over a `close` hook. A contributor who makes that choice should say so in the PR. Notes like "matches the Go SDK" do not belong in code comments.